**We'd like to know who or what is consuming tokens in Claude Code across the company. Can we slice it by something finer than a grand total?**

Yes. When Claude Code exports metrics through OpenTelemetry, the `claude_code.token.usage` metric supports several breakdowns for usage monitoring. You can split it by token `type`, by user, by team or by model. You can also split it by `skill.name`, `plugin.name` or `agent.name` to see usage for individual skills, plugins and agents.

The metric reaches your backend once telemetry is enabled and a metrics exporter is chosen, for example OTLP:

```bash
export CLAUDE_CODE_ENABLE_TELEMETRY=1
export OTEL_METRICS_EXPORTER=otlp
export OTEL_EXPORTER_OTLP_PROTOCOL=grpc
export OTEL_EXPORTER_OTLP_ENDPOINT=http://localhost:4317
```